A hotel group's developer wants a weekly copy of the staff handbooks written in Claude Docs, placed on the company intranet. Today a manager copies each tab into a Word file by hand.

The Compliance API for Claude Enterprise can download a Claude Docs document's current text, a capability that is in beta. She finds the documents with List code artifacts, where their `artifact_type` is `claude_docs`, and then calls this endpoint with a Compliance Access Key that has the `read:compliance_user_data` scope:

```
GET /v1/compliance/apps/code/artifacts/{artifact_id}/content?multi_file_format=zip
```

The response is a ZIP archive holding one Word (.docx) file for each tab that contains text. Her job unzips it and publishes those files. Comments, uploaded files, and edit history aren't included, so the intranet copy shows the handbook's text as it stands at download time.